The pilot / early-access variant in Anthropic's Claude Code communications kit is a version of the launch announcement for phased rollouts, and it goes to the pilot cohort only. Its subject line is "You're in the Claude Code pilot." The message asks each recipient to use Claude Code on at least one real task that week and then post a note in `#claude-code-pilot` covering what worked, what was annoying, and what surprised them. It tells pilots that this feedback decides how Claude Code is rolled out to everyone else. Like the rest of the kit, it is draft copy to be rewritten before sending.